API Access Management is the Okta feature that an organization must have enabled before federating Okta identities to the Claude API through Workload Identity Federation, because custom authorization servers require it. Two further prerequisites apply. The person doing the setup needs permission to create service accounts, federation issuers and federation rules in the Claude Console for the Anthropic organization. The workload must be able to request a token from Okta's `/v1/token` endpoint and to reach `api.anthropic.com`.